**My spend limit calls come back with "overage billing is not enabled for this organization". Is something wrong with my request?**

That message is about your organization's setup. The spend limit and increase request endpoints of the Claude Enterprise Admin API, which is in public beta, return this 400 when usage credit billing isn't enabled. Your Primary Owner can enable usage credits under Billing settings in Claude. A related 400, "this endpoint is not supported for this organization type", appears when the organization isn't on an Enterprise plan. Both conditions must be met, an Enterprise plan and usage credits enabled, before endpoints such as `GET /v1/organizations/spend_limit_increase_requests` or `POST /v1/organizations/spend_limits` will work.